**Claude Code behind a gateway: what happens to a request, step by step?**

Claude Code sends every model request to the gateway, the proxy your organization runs in front of its model provider. The gateway then does three things. It first authenticates the developer who made the request. Next it applies the access rules and budget rules that your organization has configured. Finally it forwards the request to the provider, using the organization's credential for that call. The developer's own credential only proves their identity to the gateway, and the call to the provider account is made with the credential that the gateway holds.